Four values can reach the engineer who deploys a Claude Enterprise MCP tunnel stack: an ID of the form `tnl_...`, a domain such as `abc123.tunnel.anthropic.com`, a connect token, and a setup token. The last one is omitted when the engineer brings their own certificates, and tokens travel through the organization's secrets manager. All four originate with an Owner in claude.ai, who creates the tokens and copies the **Tunnel ID** and **Domain**. The sequence opens with **Create tunnel** under **Organization settings > Tunnels**, where the name entered can't be changed later.